Automated safety monitoring produces findings about patterns of misuse across many requests, and the workspace's setup determines who looks at them. With Enterprise Frontier Safeguards (EFS, in beta), your team reviews the findings, and Anthropic Human Review is always off. On Anthropic-managed storage (storage that Anthropic runs) with Anthropic Human Review turned on, a small, specialized team at Anthropic can review them.